On her first day with a team rewriting an old credit-card system, a junior developer is shown a tall panel beside the Claude Code chat. She needs to learn where to look for each kind of information.

The panel is the early-access live progress pane of the code-modernization plugin, and it reads from top to bottom in a set order. First come the system and the way it is being modernized, then the steps done, then what the code is made of and how much of it is done. Below those sit the map, the phases of the plan and the modules built so far. Near the bottom are the **Next** command with its buttons and whatever needs attention. The last block, **Session**, shows what Claude is doing right now.